**Marketplace allowlists and blocklists in Claude Code**

Marketplace allowlists and blocklists are a plugin control that an administrator enforces through Claude Code managed settings. A marketplace is the catalog from which Claude Code fetches a plugin, and its source is the place it was added from, such as a GitHub repository or a directory. The administrator can name the sources the organization permits (an allowlist) or the sources it rejects (a blocklist), which restricts the marketplaces that members can install plugins from.